**Q: I've got two Zoom Meeting SDK tickets today. One person wants to hide the invite link, and another says CPU usage is terrible. How would the Zoom plugin's triage classify these?**

They land in different symptom buckets of the Meeting SDK triage intake, which is part of the partner-built Zoom plugin for Claude. Hiding the invite link is UI/customization, a bucket that includes "hide meeting info", "hide passcode/invite URL" and "remove buttons". The CPU complaint is media, which includes "no audio/video", "screen share problems" and "performance/cpu". The intake's other two buckets, signature/auth and web environment, hold symptoms such as "signature expired" and "Joining meeting timeout".